An airline's crew scheduling tools use one Claude Enterprise MCP tunnel across several clusters and hosts. An administrator sees an old-looking certificate authority (CA) and wants it removed today.

Revoking takes effect at once: requests fail immediately on any install still using that CA, until an Owner adds it again or the CA is replaced. The first step is therefore a list of CAs in use.

Print the CA fingerprint for every install of the tunnel, counting stopped installs and those that share a cluster or host. On Helm, use each install's own name and cluster context. On Docker Compose, use each one's own deployment directory. An added host uses the CA of its first host.

For research preview tunnels, this procedure requires release 3.0.0 or later.